**Handoff note: taking over a service on Claude Platform on AWS**

Priya, the translation service is yours from Monday, and these are the points that cost me the most time.

First, the name. We run on Claude Platform on AWS with the `AnthropicAWS` client. That product is documented apart from Claude in Amazon Bedrock, which uses `AnthropicBedrockMantle` and model IDs prefixed with `anthropic.`, and whose page covers its own auth paths, feature availability and regions. Bedrock also has a second, separate integration, so a snippet labelled "Claude on AWS" could come from any of three places. Look at the client class before you copy anything.

Second, the client setup. It involves SigV4 auth (AWS request signing), a `workspace_id`, short-term API keys and region requirements. Credentials also follow a precedence order, so read that order whenever your machine holds more than one credential.

Third, permissions. IAM, the AWS system for identity and access, governs which API capabilities we can call. When you add a capability, look up its action names, resource ARNs (AWS resource identifiers) and example policies in the reference at `https://platform.claude.com/docs/en/api/claude-platform-on-aws-iam-actions.md`. Do not guess an action name from a pattern.

Fourth, failures. The Claude API's Errors page explains what each HTTP error code means and gives retry guidance; our retry logic should follow it. The Rate Limits page lists current limits by tier and by model, so a number remembered for one model says nothing certain about another. Check both the tier and the model before you raise the service's request volume.